**Team plan accounts on a domain that an Enterprise admin wants to claim**

An admin consolidating Claude usage might find that one department has Team plan accounts while other staff have individual Free, Pro, or Max accounts, all on the same company domain. The individual accounts can be claimed and migrated into the Claude Enterprise workspace. The Team plan accounts cannot, since Claude Enterprise domain claiming is limited to individual accounts.